Delete Organization Webhook Endpoint is a beta method of the Claude API that deletes one organization webhook endpoint. It is called with the HTTP verb `DELETE` on this path:

```
DELETE /v1/organizations/webhooks/{webhook_endpoint_id}
```

The placeholder `{webhook_endpoint_id}` stands for the ID of the endpoint being deleted. Each call needs the header `anthropic-beta: webhooks-2026-10-07`, and Anthropic must have turned organization webhook endpoints on for the calling organization. Organizations with HIPAA readiness enabled cannot use the feature.